Four layers connect JavaScript code to Zoom's native meeting libraries in React Native. At the native end are MobileRTC for iOS and ZoomSDK for Android, which form the Zoom native SDK layer. Next comes the native module layer, `RNZoomSDK`. The context/hook layer consists of `ZoomSDKProvider` and `useZoom`, and the JS API layer is `@zoom/meetingsdk-react-native`. Together these make up the Zoom Meeting SDK for React Native, according to the architecture notes shipped with the partner-built Zoom plugin for Claude in anthropics/knowledge-work-plugins.